Reading every member's effective limit or every increase request from the Claude Enterprise Spend Limits API can take several calls, since one response holds at most `limit` rows. This applies to `GET /v1/organizations/spend_limit_increase_requests` as well as `GET /v1/organizations/spend_limits/effective`. Each response includes an opaque cursor, which the caller sends back without modification in the `page` parameter to get more rows. The sequence ends when the cursor comes back `null`. In the response, the cursor field is named `next_page`.